**Checklist for upgrading a Claude Managed Agents agent to 5.2**

*We don't call the Messages API directly; everything runs as a managed agent. What's on my to-do list for Claude Fable 5.2?*

Follow the Claude Managed Agents steps for moving an agent to a new model, since the Messages API migration guide covers Messages API code. For a move to Claude Fable 5.2 or Claude Mythos 5.2, cover three items:

1. Change the agent's model.
2. If the agent has an advisor, update the advisor's `model` at the same time, to `claude-fable-5-2` or `claude-mythos-5-2`. It is a second model name, and a Claude Fable 5.2 executor (the model doing the agent's work) needs one of those two as its advisor.
3. If the agent's `model` object sets `speed: "fast"`, remove that setting.